The effort parameter, which trades response thoroughness against token efficiency, works with these Claude model IDs:

- Claude 4: `claude-opus-4-8`, `claude-opus-4-7`, `claude-opus-4-6`, `claude-sonnet-4-6`, `claude-opus-4-5-20251101`
- Fable: `claude-fable-5`, `claude-fable-5-1`, `claude-fable-5-2`
- Mythos: `claude-mythos-preview`, `claude-mythos-5`, `claude-mythos-5-1`, `claude-mythos-5-2`
- Opus: `claude-opus-5`, `claude-opus-5-5`, `claude-opus-5-6`
- Sonnet: `claude-sonnet-5`, `claude-sonnet-5-5`, `claude-sonnet-5-6`
- Haiku: `claude-haiku-5-5`